Everything at a ski resort operator runs on AWS, including the planned agent that enters lift maintenance logs into a manufacturer's web console. The lead engineer wants a Claude Mythos model and has to decide which AWS route to take.

For the beta browser and computer use SDK toolsets, which connect Claude to a browser or desktop from Python or TypeScript, only Amazon Bedrock lists Mythos models on AWS. Bedrock offers Claude Mythos 5.1 and Claude Mythos 5 through the Messages API. Claude Platform on AWS lists no Mythos model for the toolsets.

One gap remains: Claude Mythos 5.2 appears on neither AWS list. The engineer can build on Bedrock with Claude Mythos 5.1 or 5. If version 5.2 is a must, the project needs the Claude API, Claude Models on Google Cloud or Microsoft Foundry (hosted on Anthropic).